# Questions Teams Ask After Their Enterprise Frontier Safeguards Application Is Approved

Only companies that Anthropic approves can turn on Enterprise Frontier Safeguards (EFS), which is in beta. The first answer below holds on Claude Platform, Claude Platform on AWS and Claude Models on Google Cloud (Anthropic managed). The others describe Claude Platform.

**Our application says Approved. Is EFS running?**
No. Approval makes your company eligible and nothing more. EFS stays off until your company has accepted the EFS terms and set up a workspace.

**We want Enterprise Data Controls but not EFS. Is there a separate agreement?**
There isn't. On Claude Platform, a single set of terms covers both EFS and Enterprise Data Controls, and using either one requires accepting it.

**Can we accept now and withdraw later?**
You can't reverse acceptance yourself. Read what getting access changes for your linked organizations first. Then confirm the program requirements and accept.

**Does the data retention exemption depend on the terms?**
It doesn't. The exemption lets an organization that already has Legacy zero data retention (Legacy ZDR) use supported Covered Models, the models that require data retention, under Legacy ZDR. Eligible organizations marked **Internal use** receive it whether you accept the terms or skip them. The exemption doesn't turn Legacy ZDR on, and it excludes organizations that have HIPAA readiness turned on. An exemption that comes from this application also doesn't cover Cyber Verification Program requests.

**Do we have to provide storage?**
A company that uses only Enterprise Data Controls doesn't need its own storage bucket. A company that uses EFS has another step once it gets access, which is adding cloud resources.